**Can a Home Screen widget that Claude made touch my email without asking? Is it read-only?**

A custom Claude for iOS widget (beta; Pro, Max, and Ultra plans) that uses a connected app, also called a connector, waits until you tap "Allow" in the Claude app. So does one that uses your location, Claude, or an outside website. After you allow it, the widget can use them even while the app is closed. It isn't always read-only: if the "Allow" sheet says "Can read and make changes," tapping a widget button can change things in the connected app, such as archiving an email. A widget that gets an app's content from a scheduled task or a chat doesn't ask.